# Briefing for Administrators: Who Configures What for Claude Code Action

Two kinds of admin access come up when Claude Code Action is deployed, one on GitHub and one at Anthropic.

## The repository admin

Manual setup with the direct Anthropic API is restricted to repository admins. The admin installs the Claude GitHub app from https://github.com/apps/claude, adds authentication to the repository secrets, and copies `examples/claude.yml` into `.github/workflows/`.

## The Anthropic organization admin

A team that prefers Workload Identity Federation, which replaces a stored API key with a short-lived token obtained from the workflow's GitHub OIDC token, also needs someone with admin access to its Anthropic organization. That person performs a one-time setup in the Claude Console at Settings → Workload identity:

1. Register an issuer for GitHub Actions. The issuer URL is `https://token.actions.githubusercontent.com` and the JWKS source is `discovery`.
2. Create a service account under Settings → Service accounts, add it to the workspace it should act in, and note its `svac_...` ID.
3. Create a federation rule that targets the service account and matches the repository's OIDC claims, for example with a subject prefix of `repo:your-org/your-repo:`. Note its `fdrl_...` ID.

## The values that reach the workflow

The Console values become inputs to `anthropics/claude-code-action@v1`. The `fdrl_...` ID goes into `anthropic_federation_rule_id`, the `svac_...` ID goes into `anthropic_service_account_id`, and the organization's ID goes into `anthropic_organization_id`. A workspace ID of the form `wrkspc_...` goes into `anthropic_workspace_id`, an input that is optional when the federation rule targets a single workspace.